Tool helpers in the Anthropic Go SDK (`anthropic-sdk-go`) are functions that do two jobs. First, they define tools, meaning functions in your Go program that Claude can ask to call. Second, they automatically run the conversation loop between Claude and those tools until Claude produces a final response. Tool definitions come from the `toolrunner` package, which creates `BetaTool` values. The loop is handled by `BetaToolRunner`, which you create with `client.Beta.Messages.NewToolRunner`.